**Where to find example code for keeping agent transcripts in S3, Redis or Postgres**

A TypeScript developer who wants Claude Agent SDK session transcripts stored in S3, Redis or Postgres won't get those backends by installing `@anthropic-ai/claude-agent-sdk`, and no npm release of them exists either. Sample code for all three lives in the anthropics/claude-agent-sdk-typescript repository under `examples/session-stores/`, as reference `SessionStore` adapters. Treat them as starting points: nobody maintains them as production code, and CI for the repository skips them for both builds and tests.